A data engineer has raw security feeds full of duplicates and messy records, and she is unsure whether to send them straight to a language model. Kai, a cybersecurity startup building on Claude, does not. At the core of its architecture, according to the Kai case study on claude.com, is what it calls a harness.

The harness is a layer of deterministic algorithms that ingests, cleanses, deduplicates, validates, and chunks raw security data before any of it reaches the model. After that preparation, Claude analyzes inconsistent findings and extracts insights from unstructured data. Kai does not send everything to one model either. It routes the work across Claude Sonnet and Opus models, applying whichever is best suited to each task.